A freelance developer named Marco is writing a small wrapper function for a client's booking system. The function should look up one credential store used by the client's agents, and Marco is unsure what argument it needs and whether that value belongs in a request body, a query string or the URL.

For the Claude API's beta Retrieve a Vault endpoint, the answer is the URL path. The route is `GET /v1/vaults/{vault_id}`, and it has one path parameter, `vault_id`. That parameter is a string holding the unique identifier of the vault to retrieve. A vault is the Claude Managed Agents object that stores credentials for agents to use during sessions.

Marco's function therefore accepts one string and places it at the end of the URL, as in `https://api.anthropic.com/v1/vaults/$VAULT_ID`.